Tom sells commercial solar installations. Prospects skip meetings or stop replying without his noticing for days, and fresh leads sit untouched in his customer database. John Albert, a business development rep at Anthropic, wrote on August 7, 2026 that he leans on two lighter Claude skills for this administrative load. The first, which he built, watches Gmail and Google Calendar and notifies him when a meeting is a no-show or a prospect goes dark, so he can follow up quickly. The second uses the team's CRM (customer relationship management) connector to scan for all new leads and draft a personalized first touch for them. That one runs on a schedule throughout the day, so that leads are not left waiting.